An environment in Claude Managed Agents (beta) is the configuration for where sessions run, a session being a running agent instance that performs a task. It offers two options. One is a cloud sandbox managed by Anthropic. The other is a self-hosted sandbox on your own infrastructure. The environment is separate from the agent, which covers the model, system prompt, tools, MCP servers and skills.